# IAuthServiceEvent and IMeetingServiceEvent compared

The Windows Meeting SDK guide in the partner-built Zoom plugin for Claude lists the required methods of two C++ interfaces in the Zoom Meeting SDK. The figures below are the guide's.

| | IAuthServiceEvent | IMeetingServiceEvent |
|---|---|---|
| Header | `SDK/x64/h/auth_service_interface.h` | `SDK/x64/h/meeting_service_interface.h` |
| Required methods | 6 | 9 |
| Cross-platform | first five | first eight |
| Windows-only | `onNotificationServiceStatus` | `onAppSignalPanelUpdated` |

The cross-platform methods of `IAuthServiceEvent` are `onAuthenticationReturn`, `onLoginReturnWithReason`, `onLogout`, `onZoomIdentityExpired` and `onZoomAuthIdentityExpired`.

Those of `IMeetingServiceEvent` are `onMeetingStatusChanged`, `onMeetingStatisticsWarningNotification`, `onMeetingParameterNotification`, `onSuspendParticipantsActivities`, `onAICompanionActiveChangeNotice`, `onMeetingTopicChanged`, `onMeetingFullToWatchLiveStream` and `onUserNetworkStatusChanged`.

Each interface ends with one method wrapped in `#if defined(WIN32)`, and in both cases a Windows app must implement it. The authentication one conveys the status of the notification service, while the meeting one is called after the app signal panel is updated:

```cpp
// IAuthServiceEvent
#if defined(WIN32)
    void onNotificationServiceStatus(SDKNotificationServiceStatus status, SDKNotificationServiceError error) override;
#endif

// IMeetingServiceEvent
#if defined(WIN32)
    void onAppSignalPanelUpdated(IMeetingAppSignalHandler* pHandler) override;
#endif
```

Both interfaces fall under the guide's four critical rules. Every pure virtual method (one marked `= 0` in the header) has to be implemented without exception, and that covers the WIN32-conditional ones. Required methods vary between SDK versions, so another version can call for a different list. Signatures must be exact in parameter types and order, although parameter names are free to differ.